While building a command-line tool for a museum's archive, a developer writes three subcommands: inspect, remove and fetch. He is unsure whether to identify an uploaded document by its name, by an options object or by something else.

The Claude Files API, which stores uploads for use in Messages API requests, identifies a file by its file ID, the `id` returned at upload. In the Anthropic TypeScript SDK (0.119.0 or later, no beta header), `retrieveMetadata`, `delete` and `download` each take that ID string as their positional argument:

```typescript
const fileId = "file_011CNha8iCJcU1wXNR6q4V8w";

const meta = await client.files.retrieveMetadata(fileId);
const response = await client.files.download(fileId);
await client.files.delete(fileId);
```

Since all three methods on the `new Anthropic()` client accept the same value, his tool can read one ID from the command line and pass it to whichever method the subcommand needs.